A diff may keep an unneeded check alive by widening a type annotation, or by adding a `reportUnnecessaryIsInstance` or `reportUnnecessaryComparison` suppression. When the check being preserved is an `isinstance`, `None` or `callable` test for a case the value's type already excludes, reviewers of the Anthropic SDK for Python flag it as Important. They let it stand if a wrong value would be a security problem. This is one of the repository's own rules in REVIEW.md of anthropics/anthropic-sdk-python.